**Swinging between extremes at a commercial laundry**

Linen counts at a commercial laundry are entered into desktop software by Claude Sonnet 4.6. After a few misclicks the developer pushed the model to its highest setting, and when the bill grew she planned to turn thinking off altogether.

Internal benchmarking of the `computer_20251124` computer use tool, which requires a beta header, argues against both moves on Claude Sonnet 4.6 and Claude Opus 4.6. An `effort` of `max` should be avoided, since it costs more tokens and doesn't improve accuracy on UI tasks. At the cheap end, `low` consumes fewer output tokens than disabling thinking entirely, because the model makes fewer mistakes and so retries less often. That makes `low` a strong option for a cost-sensitive loop like this one. The suggested default for both models is `medium`.